**Q: We're about to give our engineers Claude Code through a cloud provider. Is there anything model-related I should sort out before launch day?**

Pin your model versions first. Pinning means pointing Claude Code's model aliases at version-specific model IDs, using environment variables such as `ANTHROPIC_DEFAULT_OPUS_MODEL` and `ANTHROPIC_DEFAULT_SONNET_MODEL`. The benefit is that you control when your users move to a new model.

Do this before rolling out on any of these platforms:

- Amazon Bedrock
- Google Cloud's Agent Platform
- Microsoft Foundry
- Claude Platform on AWS
- Claude Models on Google Cloud (Anthropic managed)

An Opus pin on Amazon Bedrock looks like this:

```bash
export ANTHROPIC_DEFAULT_OPUS_MODEL='us.anthropic.claude-opus-4-8'
```